**Q: Now that Claude can use people's own connectors in Slack, do the ones our admin attached to the channel stop mattering? And does each person get different access through them?**

They keep working, and access through them is identical for everyone. Claude Tag connectors that an admin attaches to a Slack channel operate alongside personal connectors, which are the tools on an individual's own claude.ai account. For each service, a channel connector uses the account that the admin set up for Claude. Claude therefore reaches whatever that account can reach, no matter who in the channel is asking. Personal connectors follow the opposite rule: they serve only their owner's requests and reach only what the owner's account can reach.